# Design note: network path and certificates for a Claude Enterprise MCP tunnel

**Context.** An MCP tunnel exposes a private Model Context Protocol (MCP) server to members in claude.ai. The tunnel stack is the group of containers that runs inside the company network. A typical install has three parts: `tunnel-client`, `mcp-proxy` and `setup`.

**Direction of connections.** The stack depends on outbound connectivity to Anthropic. The tunnel client dials out with a connect token and keeps the connection open. Claude's encrypted requests then travel through the tunnel client to `mcp-proxy`, which decrypts them and passes them to the MCP server. Firewall review should therefore confirm that the stack is permitted to connect out.

**Egress through a proxy.** Going through an HTTP forward proxy is a supported way for the stack to reach Anthropic. A network that sends outgoing traffic through such a proxy can keep that arrangement for the tunnel.

**Certificates.** TLS encrypts each request from Anthropic to `mcp-proxy`, which needs a server certificate. There are two options:

- *Let `setup` handle it.* The setup component creates the server certificate and the certificate authority (CA) that signs it, then adds the CA to the tunnel with a setup token so that Anthropic can verify the certificate. Scheduled runs renew the certificate. In this mode the component calls the tunnel certificate API, and that API is in beta.
- *Use your own certificates.* This is the exception under which the setup component does not use the beta tunnel certificate API.

Record which option the team chose, since the first carries a beta dependency.